# Case study: three teams, one Slack workspace, and few overrides

A Claude Enterprise organization runs sales, support and engineering channels in a single Slack workspace. It configures Claude there through Claude Tag settings, which control whether Claude is on and how it behaves, including its instructions and model. The administrator uses the Claude Tag API, which is in beta and open only to Claude Enterprise organizations, so that each team gets a fitting setup without anyone editing channels one by one in claude.ai.

She sorts each request by level. At the top are the organization's Slack defaults, which an organization owner sets in claude.ai. Below them is the workspace, and below that the channel. A channel inherits from both higher levels by default.

All three teams want the same model, so she sets it once on the workspace. It reaches every channel that hasn't chosen a model for itself.

Support wants extra guidance on tone. Instructions work differently from other settings: what a channel stores is added to the workspace's instructions and doesn't replace them. She writes only the extra guidance on the support channel. If support drops it later, the Python argument `settings={"instructions": None}` clears it, after which the inherited instructions alone apply and the response shows none.

Engineering is content with what it inherits, so she sends nothing for that channel. A setting that should follow the higher levels is left alone.

The API also fits needs that may come up later: switching Claude on or off in one channel, approving each channel before Claude answers there, or keeping Slack configuration in a repository. An organization that already uses Terraform should manage Claude Tag with Terraform instead.